The `error` object is the core of the JSON body that the Compliance API returns on failure, in the same format as other Claude API errors. It contains `type` and `message`:

```json
{
  "error": {
    "type": "permission_error",
    "message": "Missing required scopes. Got: ['read:compliance_activities'] Needed one of: ['read:compliance_user_data', 'read:org_audit']"
  }
}
```

This body arrives with a non-2xx status code and a `request-id` response header. Include that header's value when escalating the problem to support.